**Q: What happens if I paste the same wallet twice, or put an address under the wrong chain, when adding wallets to Tres?**

The `tres-wallets-upload` skill in the TRES Finance plugin for Claude Code tells Claude to flag both mistakes during validation. For the wrong chain, it flags obvious network–address mismatches, such as a `0x...` address listed on SOLANA or a Bitcoin address listed on ETHEREUM.

For repeats within one batch, a duplicate means two rows sharing the same `(identifier, parentPlatform)` pair, where `identifier` is the address and `parentPlatform` is the network. Both rows are marked as errors, not only the second one. Because the test is on the pair, it takes a match on address and network together for rows to count as duplicates.